The lead on a spreadsheet-cleanup agent is reviewing a proposal: when Claude Sonnet 5.5 goes several tool calls without a word, the code running the tool loop would nudge it to report. He worries that interruptions will make the cleanup itself worse.

The nudge is a one-turn reminder, sent after the latest tool results as a turn-scoped system message (in beta on the Claude API), such as "The user hasn't heard from you in a while: say in a few words what you're doing, then continue." At `high` effort, and when Claude Sonnet 5.5 has a tool for messaging the user, this reminder produces more frequent updates and cuts the longest silent stretches. Task quality shows no measurable change. That result is tied to both conditions, so he should check whether his agent runs at `high` and declares a messaging tool.